**Two questions from the turbine team**

A wind-farm operator's maintenance assistant calls Claude, and its workspace uses the default Anthropic-managed storage. The engineering manager asks the developer two things: can the company's own key encrypt the stored data, and can Anthropic's reviewers be taken out of flagged cases?

On Claude Platform, both requests match Enterprise Data Controls, which offers two options for Anthropic-managed storage. One is a customer-managed key, meaning a key held in the organization's own key management service. The other is turning off Anthropic Human Review.

Access comes from accepting the EFS and Enterprise Data Controls terms. Using these options doesn't put the workspace on Enterprise Frontier Safeguards (EFS, in beta), which requires the organization's own bucket. On Anthropic-managed storage, Anthropic still stores encrypted copies of the workspace's prompts and responses.